**Q: Worst case: DocuSign fails and email fails too. What am I left with from the job-post-builder skill?**

You are left with the offer letter itself. The job-post-builder skill in Anthropic's Small Business plugin has two routes for the letter: a browser flow that sets up a draft DocuSign envelope, and a fallback email drafted through the connected mail connector (Gmail or Microsoft 365). If neither path works, the skill treats the offer letter `.docx` on disk as a complete outcome. Its instruction to Claude for that case has two parts: say that the routing did not happen, and hand over the file.